**What will I actually be able to do after Anthropic's prompt engineering tutorial?**

Anthropic's Prompt Engineering Interactive Tutorial, part of the anthropics/courses GitHub repository, lists four goals for people who complete it. The first is mastering the basic structure of a good prompt. The second is recognizing common failure modes and learning what the course calls the '80/20' techniques to address them. Learners are also expected to come away understanding Claude's strengths and weaknesses. The fourth goal is building strong prompts from scratch for common use cases. The course gives many chances to practice writing and troubleshooting prompts along the way.